Message threads on the Claude API cannot be paired with compaction on demand, the beta feature in which a developer sends a request to have Claude summarize older turns. That kind of compaction is not available with threads. Message threads are instead covered under compaction at a token threshold, the other beta kind, in which the API summarizes once input tokens reach a trigger that the developer sets.